Rafael, a student working on several open-source projects, keeps moving instruction files out of folders by hand to control which ones the assistant picks up.

Claude Code has a setting for this, called **Project instructions** (v2.1.277 or later). He types `/config` in a terminal session to open the settings panel and chooses a value:

| Value | What Claude reads |
| :- | :- |
| `claude-md-or-agents-md` (default) | `CLAUDE.md` files, or `AGENTS.md` files when no `CLAUDE.md` or `CLAUDE.local.md` is in the working directory or above it |
| `claude-md-and-agents-md` | Both kinds together |
| `claude-md` | `CLAUDE.md` files only |
| `managed-only` | At launch, only the organization's managed `CLAUDE.md` and auto memory, the notes Claude writes for itself |

With `managed-only`, a subdirectory's `CLAUDE.md` and `.claude/rules/` files and path-scoped rules still load on demand. Rafael's choice applies from the next message he sends and in every new session.